**An administrator restricts a command by its nickname**

Chloe manages Claude Code for an engineering department and knows the setup checkup by its alternate name, `checkup`. She used that name when hiding it centrally and wants to know whether the entry takes effect.

`checkup` is an alias of the bundled `/doctor` skill. A `skillOverrides` entry under an alias applies to the skill behind it when the entry is in managed settings or in a file passed with the `--settings` flag.

```json
{
  "skillOverrides": {
    "checkup": "off"
  }
}
```

Through an alias, Chloe can only restrict a skill further, never make it more visible. If managed settings also hold an entry under the skill's own name, `doctor`, that entry takes precedence. Before v2.1.260, Claude Code didn't apply an alias entry to the skill in any settings source.